`IL.md`, the placeholder Illinois bands file in Anthropic's Claude for Law School Clinics plugin, gives four housing hints that are unconfirmed and left for the supervisor to verify. Nonpayment of rent is hinted as a 5-day notice under 735 ILCS 5/9-209, and breach of lease as a 10-day notice under 735 ILCS 5/9-210. The eviction response is described as short, often days rather than weeks, citing 735 ILCS 5/9-106.1 and local rule. Security-deposit return is hinted at 45 days after termination under Chicago RLTO § 5-12-080, which is city-specific.